**The preview server that vanished with the helper**

Kwame builds marketing sites. In Claude Code he had a helper agent check some pages, and the helper started a local preview server in the background to do it. When the helper reported back, Kwame opened the preview in his browser and nothing was listening.

This is how Claude Code treats background commands started by a foreground subagent, which is the kind of helper Kwame used. The background command ends when that subagent's run ends. How the run ended makes no difference: the command stops whether the subagent finished, failed or was interrupted.

So Kwame should not count on a server started by a foreground subagent to be there afterward. To browse the preview himself, he can prompt Claude Code in his main conversation to run the server in the background.